Requests that Claude makes to Gong from a Claude Tag channel go to Gong's HTTP API. No MCP server stands behind this connection, and it is separate from any connector that a member has set up personally in claude.ai. The component making those API calls is the Gong connector that an admin configures for Claude Tag, using an access key and secret from Gong.